**Q: I always thought giving an agent a GitHub token meant it could do anything on GitHub. So why would a Claude Managed Agents dependency-bump agent need more than the repo resource to raise a pull request?**

Because the `github_repository` resource is filesystem-only. It puts the repository on disk in the session's sandbox, where the agent can read and edit files and push a branch through `bash`. Opening a pull request isn't part of what the mount provides.

PR creation comes from the GitHub MCP server, an external tool server that you declare on the agent, and specifically from its `create_pull_request` tool. Your dependency-bump agent therefore needs both pieces: the mount for changing the code and the GitHub MCP server for opening the PR.